**Q: Developer here. Does the GrowSurf plugin for Claude have anything for code snippets or for screenshots of the referral flow?**

It has tools for both. The GrowSurf plugin, a Claude marketplace listing for GrowSurf referral and affiliate programs, includes three snippet tools: `growsurf_api_library_snippets`, `growsurf_client_snippets` and `growsurf_embeddable_element_snippet`. Their names point to API library snippets, client snippets and a snippet for an embeddable element. The last name is singular, `snippet`, while the first two end in `snippets`. For screenshots, the tool is `growsurf_capture_referral_flow_screenshots`. Separately, the listing says that the plugin gives installation guidance for web, iOS, and Android.